**Q: If I pass my own `instructions` to `BetaCompactionConfig`, they replace the built-in summarization prompt completely, don't they?**

They do, for that request. In the Claude beta Messages API, `BetaCompactionConfig` compacts a conversation into a signed `compaction` block, and by default the summarization prompt is the server's own. When `instructions` are supplied, they take the place of the server's prompt instead of being added to it, and the replacement applies to the request that carries them. One condition applies to the value: a string that is empty, or that contains only whitespace, counts as absent. Sending `""` or a few spaces therefore leaves the server's prompt in use.